A metric changed on one slide of a pitch deck has to be changed everywhere else it appears. Repeated data should carry the same figures, the same formatting and the same terminology throughout, and slides should be cross-referenced at the validation stage to find any mismatch. Claude receives these instructions under the heading Multi-Slide Consistency in the pitch-deck skill, which sits in the Pitch Agent plugin of Anthropic's financial-services GitHub repository.